**Q: If I say "provisional" to ip-legal's fto-triage, it just assumes I'm a US lawyer. Correct?**

Yes, those are two of its four defaults. Provisional mode in the `fto-triage` skill, part of the ip-legal plugin in Anthropic's claude-for-legal repository, runs the freedom-to-operate triage normally with a middle risk appetite, the lawyer role, US jurisdiction and no playbook. Having no playbook means that Claude does the full analysis rather than matching against a position list.

The skill tells Claude to tag the reviewer note and every finding block with `[PROVISIONAL]`. The output closes with a message that begins, "That was a generic run against default assumptions," and invites you to run `/ip-legal:cold-start-interview` for output calibrated to your playbook, jurisdiction and risk appetite.